A command-line script takes a file location from the user, so the value arrives as an ordinary Ruby string such as `"slides.pdf"`. Handed straight to the Claude Files API upload call, those ten characters would become the uploaded content, because the Anthropic Ruby SDK (1.64.0 or later, no beta header) reads a plain `String` as data and does not open it. To send what is stored at that location, convert the string to a `Pathname` first and wrap it in `Anthropic::FilePart`.

```ruby
require "pathname"

location = "slides.pdf"
file = client.files.upload(
  file: Anthropic::FilePart.new(Pathname(location), content_type: "application/pdf")
)
```